**Why a finished task can still block another session**

Suppose one Claude Code CLI session on a Mac finished clicking through an app earlier and is still open. A second session that now tries computer use, the feature that lets Claude control apps on screen, gets an error identifying the first session. The cause is the lock that the first session took at its initial computer use action, which is released on exit and not on task completion. Exit the named session before trying again. Only one session can use the computer at once. The feature is available on Pro, Max, and Ultra plans, plus Team and Enterprise in public beta.